Cloud admins and the Product team both prepare material for an application made to Anthropic from a vendor's link, which requests zero data retention or Enterprise Frontier Safeguards (in beta). Admins gather the IDs of the company's other Claude organizations, AWS accounts, Google Cloud projects and Azure subscriptions that use Claude, giving project numbers for Google Cloud. Product says whether people outside the company use a product built on Claude and whether they can prompt the model, then adds a product link and a short description.